Every clue in a crossword builder's database came back as an empty string. The tool reads Claude's streamed reply over raw HTTP, spots the first event containing a `text` field, saves that value and moves on.

The saved value comes from an announcement, not from the content. In the Claude API's raw Server-Sent Events stream, a text block opens with `content_block_start`, whose `content_block` has empty text. The actual words follow in `content_block_delta` events, each with a `delta` of type `text_delta`:

```
event: content_block_start
data: {"type":"content_block_start","index":0,"content_block":{"type":"text","text":""}}

event: content_block_delta
data: {"type":"content_block_delta","index":0,"delta":{"type":"text_delta","text":"Hello"}}
```

To fix the tool, start an empty buffer at `content_block_start`, append `delta.text` from every `text_delta`, and save the clue once `content_block_stop` marks the block as complete.